**Q: Why are there two cancel-by dates in my renewal register, and what's the bracketed tag next to them?**

The renewal-tracker skill in Anthropic's claude-for-legal repository (commercial-legal plugin) records both on purpose. `cancel_by_calendar` is the raw arithmetic, the term end minus the notice period. `cancel_by_effective` is the last business day on which notice is effective, and `cancel_by_roll_note` explains any difference, for example "rolled back from Sunday 2026-11-01; verify against contract's business-day definition". The bracketed tag is the provenance marker that every computed `cancel_by_effective` carries, so the reminder to verify travels with the date and not with the surrounding prose:

```yaml
  cancel_by_provenance: "[model calculation — verify against the notice clause]"
```